**I came back from lunch and my Claude Code terminal has a line saying "Compacted while idle, before the prompt cache expired". I'm new to this and didn't type anything. What does it mean?**

That line is Claude Code telling you that it summarized your conversation while you were away. The feature is called idle compaction, and its notice starts with "Compacted while idle". It appears when a long terminal conversation, 200K tokens or more unless you have changed the minimum, has been idle for about 54 minutes. Claude Code compacts at that point because the prompt cache expires at one hour, and the compaction saves your next message from reprocessing the whole conversation.